`getChatbotToken()` is the token generation function shown for Zoom's chatbot-nodejs-quickstart, a Team Chat tutorial sample. It base64-encodes the client ID and client secret joined by a colon, POSTs to `https://zoom.us/oauth/token` with a Basic `Authorization` header and the body `grant_type=client_credentials`, and returns `access_token` from the JSON response.

```javascript
async function getChatbotToken() {
  const credentials = Buffer.from(
    `${CLIENT_ID}:${CLIENT_SECRET}`
  ).toString('base64');
  
  const response = await fetch('https://zoom.us/oauth/token', {
    method: 'POST',
    headers: { 'Authorization': `Basic ${credentials}` },
    body: 'grant_type=client_credentials'
  });
  
  return (await response.json()).access_token;
}
```